The inputs for customizing a Claude plugin come in three kinds: your tools, how your team works, and reference documents. "How your team works" means the defaults and standards a new teammate would need, such as what you call things, what counts as done, and when something gets escalated. Reference documents are examples of finished work, like last quarter's close package, a brand guide, a redline that landed, or a memo template. Claude reads them and writes the relevant patterns into the plugin's skills, so future output matches your formats.